File checks, a beta part of Inference hooks for Claude Enterprise, let an organization's AI security server allow or deny an uploaded file by its Microsoft Purview sensitivity labels (MIP labels). The setting **Send file content**, which passes the whole file to the server, can stay off for this. Coverage is partial: file checks handle only some uploads on claude.ai, and they don't cover every way that content reaches Claude.